Every `tool_use` block in a Claude conversation needs its `tool_result`, which shapes the cleanup of injected instructions. When a tool result contains them, replace its content with a short note and keep the block itself. Next, check the tool calls made since that result and undo whatever needs undoing. The `thinking` and `redacted_thinking` blocks that follow the injected text are deleted as well.

```text
assistant: tool_use     id = call_7
user:      tool_result  tool_use_id = call_7
           content: "Removed: contained injected instructions."
```